**Reference card: steering a Go tool runner between turns**

A run of the Go SDK's tool runner (`BetaToolRunner`, beta) for the Claude API is not fixed at creation time. Three controls alter what the next request contains, and two of them depend on their own beta constant being listed in `Betas`.

| Control | Effect | Required in `Betas` |
|---|---|---|
| `AddTools(tool)` / `RemoveTools(tool)` | Changes the set of tools mid-run | `anthropic.AnthropicBetaInlineTools2026_09_15` |
| `CompactBeforeNextTurn(anthropic.BetaCompactionConfigUnionParam{})` | Replaces the history with a summary | `anthropic.AnthropicBetaCompact2026_09_04` |

The third control is the runner's public `Params` field, which lets your code adjust the next request.

**Reading before you steer.** Deciding on a change usually means looking at the conversation first. To inspect or validate it, step the runner and read each message. `NextMessage()` moves forward one step at a time, and `All()` is an iterator over the messages in the conversation. `RunToCompletion()` is the simple one-shot method and hands back the final message.

**Example plan.** Suppose a build assistant starts with a tool that searches logs. After a message shows that the failing test has been found, the program calls `AddTools` with a tool that reruns the test and `RemoveTools` with the search tool. Later, when the conversation has grown long, it calls `CompactBeforeNextTurn` so that a summary stands in for the earlier history. Because this program uses both features, its `Betas` holds both constants: the inline-tools constant dated `2026_09_15` and the compaction constant dated `2026_09_04`.